Before each release, Amara opens her plugin catalog and every plugin folder in turn, reading the JSON for mistakes. The routine eats an hour and still misses things.

Claude Code has a validator for this. From the marketplace directory, she runs:

```shell
claude plugin validate .
```

The command reports errors and warnings on the marketplace file itself, and it also validates each entry whose `source` is a local path. That second part covers her local plugin folders in the same run. To tell the two kinds of output apart, she looks at the prefix. Problems in an entry's own manifest use the ordinary plugin validation messages, preceded by `plugins[N] plugin.json →`, where N is the entry's index. A line starting with `plugins[1] plugin.json →` points her to the `plugin.json` of the entry at index 1.